**Troubleshooting: Claude waits on a job from an earlier session**

*Applies to:* async tools on the Claude Messages API, where a slow call is answered first with a `tool_result` that has `status: "running"` and later with its outcome.

*Symptom.* A user reopens a saved conversation. Claude acts as though a build is still underway and waits for its result, although the process that ran the build shut down hours ago.

*Cause.* The API doesn't demand that a call be ended. The most recent result for the build in `messages` still says `running`, so Claude might keep expecting more.

*Fix.* Check first whether the real outcome can still be sent. If it can, send it. Otherwise give the call a result with `status: "failed"`. Its `content` has three parts in order: an identifier such as the job ID, any unsent output, and a fixed closing sentence. For example:

```
Job 12: compiled 3 modules. This tool call was stopped before it finished. Its outcome is unknown.
```

*Prevention.* Write that result into `messages` at shutdown. No API request is needed then, because the stored result takes effect the next time the conversation goes out. A different rule applies when the conversation is carrying on and only one call should end: put the `failed` result in the next request.

*Related mistake.* Some shutdown handlers always append. If Claude never responded after the call's last result, swap that result for the `failed` one instead of stacking a second. Carry over the output of a progress update (a running result with partial output) when you swap it, or Claude never sees it.